# Questions developers ask after a first Code Review pass

Code Review is the Claude feature that reviews GitHub pull requests for organizations on Team and Enterprise plans.

**Did it run my tests?**
No. A review reads the diff along with the surrounding code, and it neither builds nor executes anything. It may also miss bugs or security vulnerabilities, so an empty result isn't proof that the change is safe.

**Why is there a 👀 on my comment?**
Code Review can react with that emoji to a comment command such as `@claude review`.

**An earlier thread from the reviewer is now resolved. Can it do that?**
Yes. Besides posting comments and the **Claude Code Review** check run, a review resolves its own earlier comment threads on the pull request.

**I edited `REVIEW.md` in this pull request. Why did the review ignore my edit?**
`REVIEW.md` is the repository file that tunes what gets flagged. Code Review takes those instructions from the base or default branch only. Changes to the file that are part of the pull request under review are never followed.

**Can I write a reviewer of my own?**
You can write one as a Claude Code subagent or skill, and anyone who writes such a reviewer can use it. You invoke it during a session, or Claude does, and it runs wherever you run Claude Code.

**Is there a cloud review that I can start from Claude Code?**
Ultrareview fits that description. You launch it from Claude Code, a cloud sandbox runs it, and you must be signed in with a claude.ai account.